Mei trains sales staff through a Zoom meeting embedded in her company's learning site. Trainees take turns showing slides, and she likes the gallery layout of participants. A trainee on a phone could not present, and a colleague on an older Mac failed too.

According to the zoom-meeting-sdk-web skill, from the partner-built Zoom plugin in anthropics/knowledge-work-plugins, sending a screen share in the Zoom Meeting SDK for Web works on Chrome, Firefox, Edge and Safari 17+. It does not work on iOS or Android, which explains the phone. For Safari failures, the skill says Client View, the SDK's full-page option, requires Safari 17+ with macOS 14+.

Gallery view has wider reach. It works on Chrome, Firefox, Safari, Edge, iOS and Android, with Safari needing version 17+ on macOS Sonoma. Mei can let phone users watch in gallery view and ask presenters to use a supported desktop browser.